**Will the built-in logging show me the full prompt I sent?**

*Node.js, Anthropic TypeScript SDK, no logging library installed. I want to check my conversation array in the debug output.*

Only partly. With no custom logger, the SDK writes to `globalThis.console`. That default logger prints headers and bodies, which the SDK logs at the `'debug'` level:

```typescript
const client = new Anthropic({
  logLevel: "debug"
});
```

Node.js and Bun shorten nested values when printing, though. The `messages` field shows up as `[Array]` instead of its contents, so the prompt text inside it stays hidden.

Don't treat that shortening as redaction. The SDK redacts some authentication-related headers, such as `authorization` and `x-api-key`, but sensitive data in request and response bodies might still be visible.